# When events, the health flag and the bucket disagree

An organization that uses customer-owned storage on the Claude API has three views of a bucket. Organization webhooks (beta) deliver `external_storage.failed` and `external_storage.recovered`. The bucket's `status.healthy` field holds the result of Anthropic's daily check. The bucket itself shows which objects arrive. These views can disagree, and each disagreement points somewhere different.

**Objects arrive, yet the flag is `false`.** Working writes aren't enough to pass the check. Look for a setting that changed, such as a newly added lifecycle rule.

**Some objects stop, yet the flag might not change.** If the only failing IAM roles are those for Transcripts and Safety Cases, the daily check can still pass and both events might be missed. Watch for those objects yourself.

**Writes failed for a while, yet nothing was reported.** A failure that starts and ends between two checks might produce neither event, and the flag keeps its value.

**The flag is old.** When `status.last_checked_at` no longer advances, the check is ending without a result and the flag is unchanged. Check whether an IAM role that gives Anthropic access was removed or altered.

**The flag is current, yet no events come at all.** Suppose the default workspace's encryption key fails, and that key encrypts the webhook endpoint's name, description or signing secret. Every event might be missed until the key works again, while `status.healthy` stays up to date.

Because of these cases, the events can't be the sole failure signal. Pair them with watching object arrivals while requests are being sent, and with catching up on missed events at a regular interval, such as once a day.